ThoughtSpot Spotter, the ThoughtSpot plugin that the Claude marketplace presents as an "AI data analyst," has five tools named on its listing. In the order given there, they are:

- `check_connectivity`
- `create_analysis_session`
- `send_session_message`
- `get_session_updates`
- `create_dashboard`

The listing shows these under the heading "Tools" as names only, without descriptions or parameters.